Needing a fresh screenshot after every batch of actions, as is typical when Claude operates a full desktop, makes an agent slower than one built on more specific tools. A developer on Claude Platform should therefore check first whether a narrower tool handles the job, such as the browser use tool for a task that stays in a web browser. If none does, the fallback is the broadest and slowest option, the computer use tool.